Beatriz shares a Linear agent with two colleagues at a research lab. She asks Claude to push a small edit to it, and the provisioning step stops with the message `refusing to apply`.

In the Linear × Claude Managed Agents quickstart (anthropics/claude-quickstarts, `managed-agents/linear`), that output from the `ant apply` command means a resource was changed or archived in the Console. A `--force` flag exists, but the project's `CLAUDE.md` instruction file tells Claude to show the user the reason before reaching for it. Beatriz should therefore read the reason first. She can then ask her colleagues about the Console change and decide whether forcing the apply is what she wants.